**Screen content is untrusted input for the computer toolset**

The computer toolset (beta, in the Claude Python and TypeScript SDKs) lets a model such as `claude-opus-5-6` operate a desktop from screenshots, which means the screen's contents steer its next action. A webpage or a notification can exploit that by trying to get text typed into the wrong window or an action with real effects triggered. Regard all of it as untrusted, window titles and clipboard text included. Neither execute such content nor forward it without checking it first.